**`SendMessage` and `ListAgents` on Bedrock, Vertex and Foundry**

`SendMessage` and `ListAgents` are the tools behind cross-session messaging in Claude Code, meaning messages passed from one session to another. Release 2.1.248 (August 27, 2026) added this messaging for sessions on Bedrock, Vertex and Foundry, and for sessions with telemetry disabled. The addition covered sessions running on the same machine.